**EBITDA bridge, 100-day plan, KPI dashboard: which command asks for them**

An EBITDA bridge, a 100-day plan and a dashboard of key performance indicators (KPIs) are the three parts of a post-acquisition roadmap that Claude is told to structure in Anthropic's anthropics/financial-services repository on GitHub. EBITDA stands for earnings before interest, taxes, depreciation and amortization. To produce the roadmap, Claude is instructed to load the `value-creation-plan` skill. These directions come from the value-creation slash command in the private-equity plugin. According to the repository's README, nothing in it constitutes investment, legal, tax or accounting advice, and users are responsible for verifying outputs.